`max_tokens`, `temperature` and the other sampling parameters, `tool_choice`, `metadata`, `stop_sequences`, `stream`, `service_tier`, `output_config` (including effort), and the `thinking` configuration itself are currently not part of the prefix that the Claude API's preserved-thinking check compares. The prefix check tests whether the conversation before a replayed thinking block is unchanged. Because these request parameters fall outside the compared prefix today, they can take different values from one turn to the next without failing it.